**Delete your Claude account: when it's the right process**

Delete your Claude account is the process for closing a personal Claude account in two situations: you're not in a Team or Enterprise organization, or your personal account is on a different email address from your organization. In both, you log in to the personal account itself and follow that process from there. It is separate from Close your personal account, a setting reached from an organization account that applies to a personal account on the same email address.